**The seven workstreams of dd-checklist**

The dd-checklist skill in Anthropic's anthropics/financial-services repository (private-equity plugin) splits due diligence into seven workstreams: Financial, Commercial, Legal, Operational, HR / People, IT / Technology and Environmental / ESG. Two of them carry conditions. IT / Technology diligence is for tech-enabled businesses, and Environmental / ESG diligence (ESG standing for environmental, social and governance) is included where applicable.